**Q: How should I write up `/claude-api prompt-audit` results in a latency ticket? Can I list them as speedups?**

Keep each finding to three parts: where in the prompt the issue sits, which pattern it matches (a dated, repeated or contradictory instruction), and what edit you'd make. List them as proposals. Under the `/claude-api latency-optimize` rules, an edit becomes a win only when two results exist on your workload: the project's eval shows that quality held, and a measurement shows that the wait fell. Time the current prompt beside the edited one in the same run, on the same tasks, from the same client. With no eval, label timings "quality not checked".